An engineering manager at a manufacturer wants Claude Cowork to help define a new opening today. She goes to add the Human Resources plugin and finds that her company's admin manages plugins and hasn't made this one available yet. She assumes she has to wait.

She can go ahead now. For the new-role intake, where Cowork interviews the hiring manager and writes a role spec, the Human Resources plugin is optional. It supplies `/recruiting-pipeline` and other recruiting skills as a starting point, but the intake prompt works without it. She skips the plugin step, points Cowork at a folder with her spec template, leveling guide and team charter, and asks it to walk her through the intake, push back where she's vague, write the spec in the standard format and list what's still open for the recruiter.